**Q: We like Haiku for our chat feature. Which Haiku versions can do on-demand compaction on Google Cloud or Microsoft Foundry? Any of them, I hope?**

Just one: Claude Haiku 5.5. It is the only Haiku model listed for on-demand compaction on Claude Models on Google Cloud, whether Anthropic managed or Google managed, and on Microsoft Foundry, whether hosted on Anthropic or hosted on Azure.

With Claude Haiku 5.5 on any of those four offerings, you send the conversation to the Messages API with this parameter and receive a summary block in place of a reply:

```json
"compaction": {"type": "summarize"}
```

The feature is in beta, so include the `compact-2026-09-04` beta header on that request and on every later request that carries the block.